**The budget-countdown marker and the prompt cache**

The budget-countdown marker shows Claude how many tokens remain under a task budget (Claude Messages API, beta header `task-budgets-2026-03-13`, models such as Claude Opus 5.6). The server injects it on each request, so it does not match across requests for prompt caching. A client that lowers `task_budget.remaining` on every follow-up invalidates any cache prefix containing that value. To preserve caching, set the budget once on the initial request and let Claude self-regulate against the server's countdown:

```json
{"task_budget": {"type": "tokens", "total": 100000}}
```

`remaining` is meant for carrying a budget across history that the client has compacted or rewritten.